After a coding agent on Claude Opus 4.6 finished a GPS-track smoother for a trail-running app, the repository held several small Python scripts that nobody had asked for. The developer's first impulse was to ban new files outright.

Those scripts had a purpose. Claude's latest models sometimes create files, especially Python scripts, as a temporary scratchpad for testing and iterating before they save the final output. Working this way can improve outcomes, particularly in agentic coding. If the leftovers are the real complaint, ask for cleanup with Anthropic's sample prompt:

```text
If you create any temporary new files, scripts, or helper files for iteration, clean up
these files by removing them at the end of the task.
```

Claude keeps its scratchpad while it works on the smoother and removes the temporary files when the task ends.